**Pre-launch briefing for a model and parameter sweep**

The eval-audit-and-sweep skill, part of Anthropic's "Picking the Right Model" workshop materials, gives Claude Code instructions to follow before and at the launch of a sweep. A sweep runs one eval across many cells, each a model with particular thinking and effort settings, over repeated trials.

**Questions for the user.** Claude confirms model access and how many trials to average. All three model families (Haiku, Sonnet, Opus) are pre-selected, and one is dropped only if the user lacks API access to it. Claude does not ask the user to prune the grid. Should a single model remain, Claude flags before launching that the sweep will rank parameter settings within that model and will not produce a cross-model comparison.

**Controls.** Every cell must see the same tasks under the same conditions. That usually means pinning a seed or an explicit task-ID list, and fixing any simulated-user or judge model across cells. Extra trials vary the seed, but only after a read of the harness code confirms that the seed perturbs sampling randomness and not task selection. Where selection depends on the seed, the seed stays fixed and the harness's own `--num-trials` supplies the repeats.

**Smoke test.** If the harness was patched to pass thinking or effort, two or three tasks are run with the knob on versus off. Output-token counts or latency should differ; otherwise the parameter is probably being dropped in the call chain.

**Launch.** The sweep starts from the main session as a background process, since a subagent that exits tends to get the process tree reaped mid-run. Every cell of every trial runs concurrently, because most harnesses already retry on 429s. Cells run under different concurrency loads have non-comparable wall-clock latency, though tokens and cost are unaffected. The TTLT (time to last token) plot is therefore only indicative unless all cells shared the same load.